**Worked Example: Weighing Privacy Against Impact Data in Ask Aya**

The National Domestic Workers Alliance (NDWA) built Ask Aya, an AI support tool for domestic workers, on Claude. Its handling of conversation data shows one tradeoff from principle to verdict, as NDWA's leaders explained it to Anthropic.

**Step 1: The principle.** At its national assembly, NDWA ratified core principles for AI. One holds that AI must protect worker privacy. The others require that it be opt-in and worker-governed, that it enhance and not degrade the quality of work, and that human-centered care stay at the heart of everything.

**Step 2: The design choices.** Privacy was the first design constraint. Laura Liibbe, NDWA's senior director of product, listed four measures:

- NDWA has a zero data retention policy with Anthropic.
- The organization deletes user conversation data after seven days.
- It practices data minimization, which means not collecting information it does not need, such as legal status.
- Admin role limitations are built into the foundation of the platform.

**Step 3: The cost.** For a nonprofit, Liibbe said, losing that data after seven days can be significant for any kind of impact analysis.

**Step 4: The workaround.** NDWA anonymizes and aggregates conversations, and it monitors weekly to pull out themes and key impact indicators.

**Step 5: The verdict.** Liibbe judged the tradeoff worth it to protect workers' data. Co-founder and President Ai-jen Poo reached the same conclusion by way of trust. She argued that worker organizations like NDWA are among the last institutions that working people actually trust, and said, "So it's worth not having that data, because that trust is worth more than anything."